# Post-incident review: an agent lost its history to an empty summary

**System.** A Python research agent calls Claude Opus 5.6 through the Messages API with `tools` defined. It uses threshold compaction (beta), which summarizes older context automatically and returns the summary in a `compaction` block. The agent opts in with a `compact_20260112` edit in `context_management.edits` plus the `compact-2026-01-12` beta header, and it sets `pause_after_compaction` so it can rebuild its message list.

**What happened.** During the internal summarization step, Claude Opus 5.6 called a tool instead of writing a summary. This is a known, occasional limitation of threshold compaction in requests that include `tools`, and the response then carries a `compaction` block with `content: null`. The agent replaced its history with that block unchecked.

**Fix 1: guard the replacement.** Here `response` is the result of `client.beta.messages.create` and `messages` is the history:

```python
compaction_block = next(
    (block for block in response.content if block.type == "compaction"), None
)
if compaction_block is not None and compaction_block.content is not None:
    messages.clear()
    messages.append({"role": "assistant", "content": [compaction_block]})
```

When no summary exists, the full history stays in place.

**Fix 2: prevent the tool call.** The compaction `instructions` were set to a prompt that explicitly forbids tool use:

```text
Summarize the transcript inside <summary></summary> tags. Include relevant information in the summary for continuing the task in the next context window. Do not call any tools while writing this summary; respond with text only.
```

**Scope.** The second fix can't be carried over to a message thread, since threads don't accept `instructions`.